**Claude Admin API: what can it actually do to API keys we already have?**

Three operations are available for existing keys: reading them, renaming them, and changing their status. Creation isn't on the list, since new API keys come from the Claude Console.

Those operations suit an audit job in a Claude Console organization. A script can read the keys and check each one's `expires_at` value, give vaguely labeled keys meaningful names, and change the status of keys that need it. Rotation is only partly scriptable: someone creates the replacement key in the Console, and the Admin API can handle the status change on the old one. When a request is meant to remove access, confirm that it succeeded, because a failed request leaves the access in place.